"It's only a formatting helper," says the note attached to a folder that a lab-software developer wants approved. The folder teaches Claude to tidy experiment tables, and beside its instructions sit `clean_table.py` and `setup.sh`. The approver is tempted to wave it through as low risk.

The folder is an Agent Skill, and the enterprise risk tier assessment for Agent Skills rates code execution as a High concern. The reason is that scripts in the Skill directory run with full environment access, however modest the description sounds.

The indicator to look for is any file in the directory matching `*.py`, `*.sh` or `*.js`. Both of this folder's files match, so the approver records a High concern before deciding on deployment. The review checklist supplies the next action: run the scripts in a sandboxed environment and confirm that their outputs align with the Skill's description.